**Access checks before upgrading a managed agent's model**

Model access, sufficient rate limits and any required data retention are workspace conditions to verify ahead of pointing a Claude Managed Agents (beta) agent at a new Claude model. Skipping the retention check can produce a delayed failure. The request that updates the agent may go through, and the problem surfaces later, when a session tries to call the model. At that moment the session reports the failure as a `session.error` event.